Omar's whole team uses Claude Code, and his account has access like everyone else's. Yet right after he logs in, he gets a 400 error reading "organization disabled". Months ago he exported a key in his shell profile for a side experiment and forgot about it.

That forgotten line is the cause. A stray `ANTHROPIC_API_KEY` environment variable overrides the login in Claude Code. The fix has three parts. First, he unsets the variable:

```bash
unset ANTHROPIC_API_KEY
```

Second, he removes it from his shell profile so it does not return. Third, he restarts. Inside Claude Code, running `/status` confirms which auth is active.

A 403 Forbidden is a different problem: it means the admin has not enabled Claude Code for the workspace yet, or a corporate proxy is interfering.